To archive a federation issuer in the Claude API, a caller sends POST, not DELETE, to `/v1/organizations/federation_issuers/{federation_issuer_id}/archive`, with the issuer's ID in place of the placeholder. Authentication has to be an OAuth access token carrying the `org:admin` scope, because this endpoint does not take Admin API keys. The beta organization reference lists the operation among its Federation endpoints as Archive Federation Issuer.